The Together AI Skills plugin, found in the Claude marketplace, supplies Agent Skills for the Together AI platform, and its listing names the specific capabilities that it covers. These are serverless chat completions, image and video generation, fine-tuning, batch inference, evaluations, sandboxes, dedicated endpoints, and GPU clusters.